**Q: I've seen MCP prompts in Claude Code written two ways, one with a colon and one with double underscores. Which is the correct one?**

Both are valid. When you type `/` to view commands, Claude Code lists each prompt exposed by an MCP server as `/servername:promptname (MCP)`. Typing `/mcp__servername__promptname` also runs the prompt. For a server named `github` with a prompt named `list_prs`, the list shows `/github:list_prs (MCP)`, and this command runs it too:

```text
/mcp__github__list_prs
```

With the `/mcp__servername__promptname` form, replace any character in the server name that isn't an ASCII letter, digit, underscore, or hyphen with `_`.